**`thread_already_continued` vs. `thread_continue_in_flight`: same handling, or different?**

They are related but differ in timing. Both are 400s from message threads on the Messages API (beta header `message-threads-2026-08-12`), where each response `id` can be continued once. Both tell you that your `previous_message_id` needs to be a different `id`.

With `thread_already_continued`, a later response exists: continue from the latest response `id`, and replay if you never received it. With `thread_continue_in_flight`, another request is still running: wait for it and continue from its `id`, or replay. Replaying means sending the full conversation from your own copy in a new request with `"thread": {"type": "create"}`. Neither error uses tokens or changes the thread.